A solo founder who runs a tax-software site needs a small backend that hands out signed passes for shared browsing, and she would prefer not to write one from scratch.

The get-started guide in the Zoom plugin for Claude points to Zoom's official auth endpoint sample for the Cobrowse SDK, which keeps JSON Web Token signing server-side to protect the SDK Secret. Setup takes four steps: clone it, install dependencies, create a `.env` file and start the server.

```bash
git clone https://github.com/zoom/cobrowsesdk-auth-endpoint-sample.git
cd cobrowsesdk-auth-endpoint-sample

npm install

cat > .env << EOF
ZOOM_SDK_KEY=your_sdk_key_here
ZOOM_SDK_SECRET=your_sdk_secret_here
PORT=4000
EOF

npm start
```

She replaces the two placeholders with her own SDK Key and SDK Secret, and the guide's example uses port 4000. The server runs on the base URL that she configures for her token service.